A hospital systems technician tries to log a scheduling clerk out of Claude, gets refused, and needs to know which credential would work instead. She used Sign Out User from the Claude platform's beta organization Users API:

```
POST /v1/organizations/users/{user_id}/sign_out
```

The reply carried HTTP status 403 and the error code `cannot_sign_out_managed_member`. This code means two things together: the member has the `managed` role, and the API key or token used for the request cannot sign them out. The refusal concerns this particular credential, and the error message says which keys and tokens can do it. Her next step is to read that message and repeat the request with one of the keys or tokens it names.